Large-scale code analysis is one of the use cases Anthropic listed on August 12, 2025 for Claude Sonnet 4's 1M token context. A developer loads an entire codebase, including its source files, tests and documentation. Anthropic said Claude Sonnet 4 can then understand the project's architecture, identify dependencies that cross between files, and suggest improvements that account for the complete system design.